The first-match rule in the Claude Tag API (beta, Claude Enterprise only) picks the response when more than one restriction on Bundle changes describes an organization. The order is: a restricted compliance configuration such as zero data retention, use of a customer-managed encryption key (CMEK), approval for CMEK or a setup where Anthropic cannot rule one out, data storage outside the US, and not being enabled to run Claude's sessions in the cloud. Only the earliest match counts. The organization's Anthropic account team can say what it is able to change.